The synthesize-research skill in Anthropic's product-management plugin (anthropics/knowledge-work-plugins on GitHub) sets three working rules for affinity mapping, the method of grouping research notes into clusters by similarity. Categories are not defined ahead of time; they emerge from the data. Each note carries one observation, and multiple insights are not combined on a single note. Notes move between clusters freely, because, in the skill's words, "The first grouping is rarely the best."